**`mimeType()`, `detail()`, `body()`, and `filename()` in Java SDK v3**

`mimeType()` and `filename()` on `McpResourceFile`, `detail()` on `CredentialSource`, and `body()` on `HttpRequest` each return an `Optional` in v3 of the Anthropic Java SDK, the version that uses Claude API version `2026-10-21`. In v2 they handed back the value itself, or `null` when there was none. Declare the result as an `Optional` and test it with `isPresent()`:

```java
// v2
String filename = file.filename();
if (filename != null) {}

// v3
Optional<String> filename = file.filename();
if (filename.isPresent()) {}
```